The copywriter for a résumé-feedback service sold to career centers drafts a tip: "Accept the suggested budget, or fine-tune it to the cent." An engineer reviewing the draft stops at both halves of the sentence.

Career centers pay for the service's Claude usage through Linked billing, a beta feature of Claude Platform OAuth. Its approval page has a **Set a monthly spend limit** screen, where the amount field starts empty, so no suggested figure exists. The person types the app's spend cap, the most it can bill per month, in whole US dollars, such as 75. The alternative is clicking **Continue without a limit** and confirming. That choice saves no new cap, so an earlier saved cap or the customer's default cap still applies. Until the app is live, separate rules for caps while testing apply.